The `cache_control` field is how a Claude API request enables prompt caching for tool schemas, the definitions of the tools that Claude is given. The field goes on the last tool in the tools list, with this value:

```python
"cache_control": {"type": "ephemeral"}
```

Placing it there caches the tool schemas, so follow-up requests with identical tools can read them from the cache.